A museum's education coordinator wants answers that look like an article, with small numbers in the text and references at the bottom. The Claude API's citations feature, supported on all current Claude models, returns structured data that an application can render this way. The Claude Cookbook's Python helper appends markers such as [1] after each cited text block and lists each unique `cited_text` (the supporting passage) with its `document_title` below the answer. The same helper serves plain text and PDF responses. This shortened version omits its sorting by location:

```python
def visualize_citations(response):
    seen, notes, out = {}, [], ""
    for content in response.content:
        if content.type == "text":
            out += content.text
            if hasattr(content, "citations") and content.citations:
                for citation in content.citations:
                    cited = " ".join(citation.cited_text.split())
                    key = f"{citation.document_title}:{cited}"
                    if key not in seen:
                        seen[key] = len(seen) + 1
                        notes.append(f'[{seen[key]}] "{cited}" found in "{citation.document_title}"')
                    out += f" [{seen[key]}]"
    return out + "\n\n" + "\n".join(notes)
```

A passage cited twice keeps one number.